# How to leave a Claude Code session running unattended

A permission prompt pauses Claude Code until someone responds. The Boolean setting `permissions.denyInsteadOfPrompting` changes that: a tool call that would have waited on a prompt is denied, and the turn carries on. The key is unset by default, which is why calls that need approval normally prompt you.

**1. Confirm the version.** The setting needs Claude Code v2.1.319 or later.

**2. Edit your user settings.** Add this to `~/.claude/settings.json`:

```json
{
  "permissions": {
    "defaultMode": "auto",
    "denyInsteadOfPrompting": true
  }
}
```

The first key starts sessions in auto mode. That mode drops routine prompts, and a background classifier checks actions such as shell commands and network requests against your request before they run. The second key denies whatever would still fall back to a prompt.

Only user settings, managed settings, and `--settings` can set `denyInsteadOfPrompting`. A repository has no way to turn it on for you. Writing `false` equals leaving it unset, so one `true` in any of those three sources keeps the denials in force.

**3. Account for other requests that disappear.** An elicitation request, in which an MCP server asks for an answer, is cancelled unless an `Elicitation` hook responds to it. Where the notice about billed classifier requests would open a dialog, Claude Code skips the dialog and denies the actions that depend on those requests.

**4. Answer two things before you walk away.** The workspace trust dialog and project MCP server approval can still hold the session, even with the setting on. Respond to both first.